`server_tool_use.web_fetch_requests` is a field in the `usage` object of a Claude Messages API response. It reports how many web fetch calls were made in the request, web fetch being the tool that retrieves webpage and PDF content. The field appears next to token counts such as `input_tokens` and `output_tokens`. This example shows one fetch:

```json
{
  "usage": {
    "input_tokens": 25039,
    "output_tokens": 931,
    "cache_read_input_tokens": 0,
    "cache_creation_input_tokens": 0,
    "server_tool_use": {
      "web_fetch_requests": 1
    }
  }
}
```